Which numbers can Claude pull from Vibe.co? Just spend?

More than spend. With the Vibe.co streaming TV platform connected, Claude can show spend, reach, completion rate, conversions and ROAS, which stands for return on ad spend. Those figures can be broken down along five dimensions: campaign, channel, creative, geography or device. An advertiser could look at conversions by creative, for instance, or reach by geography. Vibe.co's Claude marketplace listing also names spotting what changed as a capability, with the stated aim of letting the advertiser act quickly.